**Setup tokens on the tunnel's page**

**Setup tokens** is the part of a Claude Enterprise MCP tunnel's page in claude.ai where an Owner revokes a setup token, the credential that can add a certificate authority (CA) to the tunnel. Revocation leaves in place any CA that the token added. For that reason the Owner follows it with a second check: comparing the CA fingerprints of the tunnel's installs with the entries under **Certificates** on the same page. Do both steps once for each setup token.